Facial age estimation is one accepted way to confirm that a Claude user is 18 or over, though available options may vary. The user takes a selfie, and the technology of the age verification provider (Anthropic uses Yoti and Persona) estimates the user's age. No ID document is needed to start, but the user may be asked for an ID if more information is needed.